**Q: I've used the same quote layout for years. Is it true that Claude's proposal-builder skill is meant to stick with my template instead of imposing its own?**

Yes. The proposal-builder skill, part of Anthropic's Small Business plugin in the GitHub repository anthropics/knowledge-work-plugins, tells Claude to use the business owner's own proposal template whenever one exists. The skill does carry a layout of its own, written out in its reference file `proposal_structure.md`, but that layout is the fallback for when there is no template to follow. It has a second role as well: for an owner who has never had a template, it is the layout that Claude is told to offer to save as one.